Stitching drone photos into a site map is slow, so a surveying assistant written in Python spends long stretches paused after Claude asks to wait. An exception during one pause left a saved history whose final tool call had no answer.

The assistant uses async tools on the Claude Messages API, and the pause is a hold: the wait call stays unanswered until a running call finishes or a time limit passes. Anthropic's example Python loop avoids the problem through ordering. It stores a response in `messages` only once each of that response's calls has a result, so an error during a hold can't leave a call unanswered.

Cleanup gets simpler too. A held wait call isn't in `messages` when that loop stops, so it needs no answer. A program that stores responses earlier must answer it, preferably with `A result arrived.`